Inside a dental-lab scheduling tool, a background program fetches agent jobs, confirms receipt, reports that it is alive and halts jobs. Its developer gave the role permission to read and modify the environment, yet each of those calls is denied.

Claude Platform on AWS puts the handling of Claude Managed Agents environment work under a dedicated IAM action, `ProcessEnvironmentWork`. `GetEnvironment` and `UpdateEnvironment` authorize none of its five routes:

```text
GET  /v1/environments/{id}/work/poll
POST /v1/environments/{id}/work/{work_id}
POST /v1/environments/{id}/work/{work_id}/ack
POST /v1/environments/{id}/work/{work_id}/heartbeat
POST /v1/environments/{id}/work/{work_id}/stop
```

Adding `aws-external-anthropic:ProcessEnvironmentWork` to the role's policy covers polling, posting to a work item, acknowledging, heartbeating and stopping. The AWS managed policy `AnthropicSelfHostedEnvironmentAccess` is an alternative: it contains this action along with `GetEnvironment`, `GetSession`, `UpdateSession`, `GetSkill` and `CallWithBearerToken`.